**Who fixes a plugin that has a broken manifest**

Kwame, a technical writer, has retried a Claude Code add-on install four times and gets the same complaint about a bad file each time. His colleague Ana wrote the add-on.

The add-on is a plugin, and the message is `has a corrupt manifest file` or `has an invalid manifest file`. It refers to the plugin's `.claude-plugin/plugin.json`. The plugin's author has to fix that file, and the plugin can't be installed until then, so Kwame's retries won't help. As someone who isn't the author, he reports the message to the owner of the marketplace, the catalog that lists the plugin.

Ana, as the author, reproduces the problem in her shell:

```shell
claude plugin validate <plugin-directory>
```

The command shows the same error along with the offending path, and she fixes the file from there.